The validate-data skill in Anthropic's Data Analyst plugin defines three of its data quality checks as follows. Null handling means checking null rates in key columns and making sure nulls are excluded, imputed or flagged appropriately. Deduplication means confirming that bad joins or duplicate source records have not caused double-counting. Filter verification means confirming that all WHERE clauses and filters are correct, with no unintended exclusions. All three sit in the skill's pre-delivery QA (quality assurance) checklist.